A school district's technician, Jorge, is asked to keep Claude from throwing away staff email. The add-in file he deploys already switches off one other feature in some of its addresses, and one address contains a `#`.

In Claude for Outlook, mail deletion is turned off in the manifest, the XML file used to deploy the add-in. Jorge searches for `https://pivot.claude.ai/?` and adds this to the end of every URL that starts that way:

```
&amp;disabled_features=mail.delete
```

Where a URL has a `#`, the text goes before the `#`. Where a URL already has `disabled_features`, he adds `mail.delete` to the existing list instead:

```
disabled_features=thumbs,mail.delete
```

The setting applies only to the add-in installed from this file. A list from a bootstrap endpoint, Entra claims, or the Enterprise Admin Console replaces the manifest's list.